# Review comments: onboarding notes for Claude Code plugin marketplaces

A pull request adds setup notes for two plugin marketplaces (catalogs that Claude Code installs plugins from). One is on the company's GitLab server and the other is on GitHub.

```
1. GitLab catalog:  /plugin marketplace add team/plugins
2. Ask in chat how to get the stable branch.
3. GitHub catalog: every developer runs this in the repo:
   claude plugin marketplace add your-org/your-marketplace --scope project
   Don't commit .claude/settings.json.
```

**Line 1.** Claude Code will look for this on the wrong host. `owner/repo` shorthand refers to github.com in every case, so a marketplace on GitLab, Bitbucket, GitHub Enterprise Server or any other git host needs its full URL. Please also state the prerequisites, which are `git` and access to the host from the developer's machine.

```
/plugin marketplace add https://gitlab.example.com/team/plugins.git
```

**Line 2.** The notes can answer this directly. Appending `#<ref>` pins a branch or a tag, for git-URL marketplaces as well as GitHub ones:

```
/plugin marketplace add https://gitlab.example.com/team/plugins.git#stable
```

The GitHub form follows the same pattern: `your-org/your-marketplace#stable`.

**Line 3.** The command is right, but the instructions around it defeat its purpose. With `--scope project`, one person runs it a single time from a shell in the repository and then commits the `.claude/settings.json` that it writes. After that, Claude Code registers the marketplace for teammates who work in the repository. Registration has one condition that the notes should mention: the teammate must trust the folder. Replace the step with "trust the folder in Claude Code", and add the settings file to this pull request.